**Q: My understanding is that Morningstar Credit Analytics reaches Claude through MCP, and that it's meant for investment work. Is that right?**

Yes, on both points. Morningstar's listing in the Claude marketplace calls Morningstar Credit Analytics an "MCP-powered connector" and says it integrates Morningstar's investment data and independent research directly into AI workflows. The purposes that Morningstar names are supporting investment decisions, due diligence and portfolio strategy. Morningstar describes the data as "comprehensive" and the intelligence as "trusted, unbiased," which are the company's own words for its product.